# Design note: preparing allowed-site lists for Claude Desktop 20.12914.0

**Scope.** This note covers the built-in browser in Claude Desktop on third-party (3P), for organizations that list specific egress hosts and let Claude open only approved sites.

**The version difference.** Under the `block` value of `builtinBrowserDefaultDomainPolicy`, versions before 20.12914.0 open a site only if both `builtinBrowserAllowedDomains` and `allowedEgressHosts` include it. Version 20.12914.0 and later open everything in `builtinBrowserAllowedDomains`, whatever the egress list says. Under the default `allow` policy, Claude can open only sites on the egress list.

**Action with configuration keys.** Ahead of the update, take any site Claude must not open out of `builtinBrowserAllowedDomains`, or put it in `builtinBrowserBlockedDomains`.

**Action with the Enterprise Admin Console.** These organizations use the console in place of keys. The controls are on claude.ai in **Organization settings**, on the **Capabilities** page of the **Desktop 3P** section:

- **Allow the built-in browser**, under **Built-in browser**, takes effect after users restart Claude Desktop. The firewall must also permit `releases.claude.com` for the site safety check.
- **Manage site permissions**, under **Browser site permissions**, holds the choice between all sites except blocked ones and allowed sites only, plus the sites themselves. Claude in Chrome uses the same permissions, and edits need no restart.

Organizations on allowed sites only should review them before the update, since Claude can afterwards open them even when the allowed egress hosts omit them.

**Remaining gap.** The egress list restricts what pages load and send, but a link, button, form, or script on an allowed page can still reach a blocked or unlisted site. Claude Desktop also leaves some script-opened connections unchecked, so the firewall or proxy should enforce the limit too.